The retrieval prompt in Claude Academy's portfolio performance review workflow does more than list the data to fetch from FactSet. It closes by describing the portfolio to Claude: "These holdings represent 60% of my portfolio with initial investments made in Q1 2024." The holdings in this example are two technology stocks, MSFT and AAPL, so Claude learns both their share of the portfolio and when the user first invested in them.